`include_archived` is an optional boolean query parameter of the Claude API's List Workspaces endpoint (`GET /v1/organizations/workspaces`). It decides whether Workspaces that have been archived appear in the response. Its default is false, so they are omitted unless the caller asks for them. Setting it to true adds them to the results:

```
GET /v1/organizations/workspaces?include_archived=true
```